**`OpenTelemetry = false` on `AnthropicClient` (C#)**

Setting the `OpenTelemetry` property to `false` in the Anthropic C# SDK turns OpenTelemetry spans off for a single client. A span is the trace record of one operation, such as a Claude API call made through the SDK. The assignment goes in the object initializer when the `AnthropicClient` is constructed, and its scope is that one client.

```csharp
using Anthropic;

AnthropicClient quietClient = new() { OpenTelemetry = false };
```